**Q: Something bugs me about URL client IDs in MCP. My authorization server fetches whatever address a stranger hands it. Isn't that dangerous?**

Yes, and the risk is called Server Side Request Forgery (SSRF). SEP-991, a Model Context Protocol (MCP) proposal created 2025-07-07, identifies it for Client ID Metadata Documents, where the `client_id` is the URL of the client's JSON description. A malicious client could use the fetch to send non-metadata requests on the authorization server's behalf, for example by supplying the URL of a private administration endpoint that the server can access.

Prevent it by validating the URLs, and the IPs they resolve to, before initiating the fetch. SEP-991 is Final and records the accepted design; the current MCP specification covers later changes.